Nothing in a user's Rystad account is changed when Claude pulls figures from Rystad Energy's datasets through its marketplace plugin. The connection only runs queries, and those queries go against the data covered by the user's subscription, such as product cubes like UCube or PowerCube. This read-only design belongs to the Rystad Energy - Ask Data connector.